The prompt never came. A developer at a company that extracts fields from freight customs forms expected to be asked about end users during workspace setup, and she is unsure how to get the single ID that her requests should carry.

Her company answers No to the question about end users and holds the key and bucket, so on Claude Platform one user profile can cover the whole application for Enterprise Frontier Safeguards (EFS). The Claude Console only might ask the question when EFS is turned on. When it doesn't ask and the application has no approved user profile, she creates an `application` user profile and requests EFS approval for it.

The same route applies when EFS was turned on with the Admin API. The approval request goes to the Anthropic account team, or to the Anthropic sales team if the company has no account team.